**A coworker told me the Claude Agent SDK is TypeScript only. My backend is Python, so am I stuck without proper reference docs?**

Your coworker is mistaken. The Claude Agent SDK comes as both a TypeScript SDK and a Python SDK, and the Claude Code docs give each one its own full API reference with examples. For your backend, open the Python SDK reference; a TypeScript team would use the TypeScript SDK reference.

Each language also has its own GitHub repository with a changelog and an issue tracker for bug reports: `anthropics/claude-agent-sdk-python` for Python and `anthropics/claude-agent-sdk-typescript` for TypeScript.